**Finding out what to install on an SSH host for Claude Desktop**

An administrator who must learn which versions a preinstalled SSH host lacks has two places to look. The first is the copied details of the error card, which may give a range for Claude Code; every version within that range is acceptable. The fallback, if that text names nothing, is the `ssh.log` file in the logs directory of the user's device, where each missing file is named. The user gets the copied text by choosing **View details** and then **Copy details** on Claude Desktop's card `Ask your admin to set up Claude on <host>`, shown where `sshHostProgramsPreinstalled` is on.